During a cleanup of a property-management platform, an engineer finds three small services labeled only by nickname: "haiku 4.5" tags maintenance requests, "haiku 3.5" pulls dates from leases, and "haiku 3" sorts email. She has to decide which can stay as they are.

Claude Haiku 4.5 is the previous-generation Haiku and is still served on the Claude API, under the model ID `claude-haiku-4-5`. The tagging service can keep it. Claude Haiku 3.5 and Claude Haiku 3 are retired there, since February 19, 2026 and April 20, 2026 respectively, and are no longer available. Amazon Bedrock and Claude Models on Google Cloud (Google managed) set their own schedules. For both retired models, the suggested replacement is Claude Haiku 5.5, so she points the lease and email services at `claude-haiku-5-5`.